**Q: We had `custom_instructions` in our v0.x Claude Code Action workflow. I assume `--system-prompt` is the v1.0 equivalent?**

It is not. The `custom_instructions` input migrates to `--append-system-prompt` in `claude_args`, the v1.0 input that passes Claude Code CLI arguments. The two flags behave differently. `--system-prompt` replaces the entire default system prompt, whereas `--append-system-prompt` appends to the default and keeps Claude Code's built-in prompt. Appending matches what `custom_instructions` did in v0.x. A workflow that had `custom_instructions: "Follow our coding standards"` becomes:

```yaml
- uses: anthropics/claude-code-action@v1
  with:
    anthropic_api_key: ${{ secrets.ANTHROPIC_API_KEY }}
    claude_args: |
      --append-system-prompt "Follow our coding standards"
```

A flag such as `--system-prompt "Focus on security"` would instead discard the default prompt and use only that text.